One value is enough to name an AWS account or a Google Cloud project in Anthropic's Verification Portal, but Microsoft Azure asks for a pair. First confirm that the subscription already holds a Claude model deployed in Microsoft Foundry, because linking requires it. Then collect the subscription ID and the directory (tenant) ID and enter the two of them. Companies whose customers reach Claude through their product on Claude in Microsoft Foundry skip this form and leave the link to their account team.